Chen Wei's continuous integration includes a scanner that refuses suspicious package versions. He assumes that a refused upgrade never gets installed anywhere, and he's about to let Claude fix broken `renovate[bot]` pull requests.

That assumption needs a second look before he lists the bot for PR Steward in `.claude/skills/steward/SKILL.md`. PR Steward can start by itself when a check fails on a listed bot's pull request. To reproduce the failure, it checks out the pull request's branch and can run the repository's installs, builds, and tests. The updated dependency's code then runs wherever PR Steward runs.

A failed check from a dependency scanner, or from another tool that blocks packages, can start PR Steward too. It might therefore install a version that his CI refused. Chen Wei limits PR Steward's environment and credentials to what it needs to build and test his code.